The static analysis tool in Kwame's pipeline exports several hundred alerts, and he suspects many are false alarms. He has been opening them one by one in a spreadsheet and marking each real or not.

Vulnerability Triage, part of the Claude Security plugin for Claude Code, fits this job. It takes a list of findings that you already have and checks whether they hold up against your code. Two kinds of list work: a SARIF 2.1.0 file from another scanner (SARIF is a standard format for scan results), or the `CLAUDE-SECURITY-<timestamp>/` directory of an earlier scan by the plugin itself. If Kwame's tool exports SARIF 2.1.0, he passes the file's path:

```text
/claude-security triage results.sarif
```

One warning applies: triage only a list that comes from an origin you trust. The plugin needs a paid plan, Anthropic API access, or a third-party provider, plus Python 3.9 or later.